Audio, video, transcript and chat each have their own read scope in Zoom Realtime Media Streams (RTMS), once for meetings and once for webinars. The webinar set applies only when webinars are used: `webinar:read:webinar_audio`, `webinar:read:webinar_video`, `webinar:read:webinar_transcript` and `webinar:read:webinar_chat`. The meeting set is `meeting:read:meeting_audio`, `meeting:read:meeting_video`, `meeting:read:meeting_transcript` and `meeting:read:meeting_chat`. The Zoom plugin for Claude's RTMS quickstart lists these eight scopes in its setup steps for a General App.